Everything redeployed cleanly at a film post-production house, but an administrator reviewing the connection to the render-queue tool in claude.ai spots a familiar fingerprint marked as revoked.

That finding needs action now. The install is a Claude Enterprise MCP tunnel with a server certificate that the setup component issues. If an Owner finds the install's certificate authority (CA) fingerprint revoked under **Certificates** on the correct tunnel, the CA that setup created must be replaced right away; requests fail on any install that still uses a revoked CA. The engineer records the old fingerprint, because cleanup depends on it. It is the value used when comparing CA fingerprints with the wrong tunnel's installs, and when an Owner revokes credentials on the wrong tunnel's page. Those two cleanup steps apply only if another tunnel was involved. Research preview tunnels need release 3.0.0 or later.